A chief operating officer is weighing whether to let staff ask an AI for company numbers in chat. Before agreeing, he wants to know whether the vendor does this itself and what share of questions gets answered.

Anthropic reported a figure for its own use of Claude Tag, the product that puts Claude in Slack channels. In "The Claude Tag guide for startups" (November 13, 2026), Anthropic said that in one of its data channels over a month, Claude Tag answered more than 75% of the questions people posted, typically within a minute or two. The figure covers one channel and one month.

The guide also says how Anthropic's setup works. Claude Tag draws on governed data and the same definitions that analysts use. Those definitions live in a versioned repo, and Claude re-reads that repo in every conversation.